**Limiting the sub-agents a Claude Code agent can spawn**

An agent author may want control over which sub-agents that agent is able to start. Claude Code 2.1.33 (February 6, 2026) made such a restriction possible from inside the agent's frontmatter, in the "tools" entry. The form to write there, replacing the placeholder in parentheses with a sub-agent type, is:

```
Task(agent_type)
```